The AWS CLI command `aws bedrock start-trusted-access-program-account-application` starts an application to become an Enterprise Frontier Safeguards (EFS) platform on Amazon Bedrock:

```bash
aws bedrock start-trusted-access-program-account-application \
  --program-identifier anthropic-efs-platform \
  --region us-east-1
```

Its response contains an `applicationToken`. The applicant places that value in the following link and opens it within an hour. The completed link should be treated as a secret.

```text
https://portal.anthropic.com/partner-login/aws#applicationToken=<application token>
```